**`networkPolicy.egress.enabled` and its two allowlists**

`networkPolicy.egress.enabled: true` restricts outbound traffic from the pod that Anthropic's Helm chart deploys for Claude Platform MCP tunnels (research preview). With it on, populate `networkPolicy.egress.mcpServers` with pod label selectors or CIDR ranges that cover the upstream MCP servers. Traffic from cloudflared to the tunnel edge has its own setting, `networkPolicy.egress.cloudflaredEgressCIDRs`. Egress restriction is an addition to the default posture, in which ingress to the proxy pod is already denied through `networkPolicy.ingress.enabled: true`.

```yaml
networkPolicy:
  ingress:
    enabled: true
  egress:
    enabled: true
```